**My rule for coding has always been to use the strongest model for everything. Is that still what Block does now that it has Claude Fable?**

It isn't. Bradley Axen, Block's Head of AI Capabilities, told Anthropic in October 2026 that this was the first time he could remember, since Block started using LLMs for code, when the answer wasn't just "use the most frontier model 100% of the time." In his view, Claude Fable 5's intelligence is most valuable on big problems, and smaller models can fill in many of the details on code changes. He described Fable's release as a big step change in how large a problem could be taken on at once, while noting that a lot of models had since started to close the gap and that Opus was very good too.